**Opting in to PowerShell in Claude Code**

Where native PowerShell execution isn't already on, such as macOS, Linux and WSL, Claude Code accepts the opt-in from either of two places: the environment or `settings.json`. Those three platforms also need `pwsh` (PowerShell 7 or later) installed and reachable through `PATH`. The switch for the PowerShell tool, which is in preview, is `CLAUDE_CODE_USE_POWERSHELL_TOOL=1`. In the settings file it looks like this:

```json
{"env": {"CLAUDE_CODE_USE_POWERSHELL_TOOL": "1"}}
```